The orchestrator-workers pattern, where an orchestrator LLM decides on subtasks and worker LLMs perform them, excels in three areas according to the Claude Cookbook recipe of December 19, 2024. One is content generation that needs multiple perspectives, such as marketing, documentation and creative writing. Another is analysis that benefits from different analytical lenses. The third is problem-solving in which the decomposition strategy, meaning the way the work is divided into parts, depends on the problem itself.